The `/analyze-bond-rv` command of the LSEG Financial Analytics Plugin fixes the order of its output. Its instruction to Claude reads: "Lead with the rich/cheap assessment and supporting evidence. Follow with spread decomposition and scenario tables." The verdict on the bond's relative value therefore comes ahead of the breakdown into G-spread, credit spread and residual, and ahead of the results from the rate shift scenarios.